An older Claude Code installation with a broken `~/.claude/plugins/known_marketplaces.json`, the registry of added plugin marketplaces, gave no report of that failure when you ran `claude plugin install`. The absence of the `Failed to load marketplace configuration` message on such a version therefore doesn't show that the file is healthy. The version boundary is v2.1.246: releases before it left the failure unreported, and from v2.1.246 the install command reports it.